**Q: Our MCP server numbers its SSE events so they're unique within each session. What replaces that once there's no session to scope them to?**

The scope becomes the whole server. The earlier Model Context Protocol wording made SSE (server-sent events) event IDs "globally unique across all streams within that session." SEP-2567 (created 2026-03-11) changes the constraint so that an event ID is globally unique across all streams the server manages. The purpose is that a `Last-Event-ID` value resolves to a single stream. If your IDs already encode the originating stream, as existing MCP guidance suggests, that already implies the new constraint. SEP-2567 is a Final record of the accepted design, and the current MCP specification is authoritative for later changes.